**Q: How do I tell totalVI where my RNA counts, proteins and batches are stored?**

Register the AnnData object with `scvi.model.TOTALVI.setup_anndata` before creating the model. The CITE-seq reference in the scvi-tools skill of Anthropic's Bio-Research plugin makes this call:

```python
scvi.model.TOTALVI.setup_anndata(
    adata,
    layer="counts",
    protein_expression_obsm_key="protein_expression",
    batch_key="batch"  # Optional
)
```

Each argument points to one part of the object. `layer="counts"` names the layer that holds the raw RNA counts. `protein_expression_obsm_key="protein_expression"` names the `obsm` entry that holds the surface protein matrix, which must be raw ADT (antibody-derived tag) counts, not CLR-normalized data. `batch_key="batch"` names the batch column and is optional.